`docx-js.md`, the docx skill tutorial in the resume-generator demo of anthropics/claude-agent-sdk-demos, says that table widths in the `docx` JavaScript library must be set in two places. One is a `columnWidths: [width1, width2, ...]` array on the `Table`. The other is `width: { size: X, type: WidthType.DXA }` on each `TableCell`, where DXA means twentieths of a point.

```javascript
new Table({
  columnWidths: [4680, 4680],
  rows: [new TableRow({ children: [
    new TableCell({ width: { size: 4680, type: WidthType.DXA },
      children: [new Paragraph({ children: [new TextRun("Header")] })] }),
    new TableCell({ width: { size: 4680, type: WidthType.DXA },
      children: [new Paragraph({ children: [new TextRun("Bullet Points")] })] })
  ] })]
})
```